A chat interface sends a message, shows Claude's reply, and then waits for the person's follow-up. A script may likewise read what Claude said before deciding what to ask next. Both cases are interactive, and in both the next step depends on the response. In the Python Agent SDK, which connects Python code to Claude Code, such programs should use `ClaudeSDKClient` instead of `query()`.